**Was it a limit, or the workflow's own fault?**

When a Claude Managed Agents (beta) workflow run ends in `error`, the error type helps separate exceeded limits from faults in the program the agent wrote. Running out of lifetime yields `timeout_error`, and starting too many agents yields `thread_limit_error`. Any other server limit on workflows, or a run the server couldn't continue, yields `unknown_error`. Code that failed, or a violated workflow rule that isn't a limit, points to the workflow itself and is labeled `program_error`.